**How do I look up one user profile in the Claude API if I already have its ID?**

Send a GET request to the Get User Profile endpoint, `GET /v1/user_profiles/{user_profile_id}`, with the profile's ID in place of `{user_profile_id}`. The call fetches that single profile so you can check the details stored for it.

A user profile in the Claude API is a record of an entity that your platform serves through the API, such as an end-user of your product. For the profile with ID `uprof_011CZkZCu8hGbp5mYRQgUmz9`, the request line is:

```
GET /v1/user_profiles/uprof_011CZkZCu8hGbp5mYRQgUmz9
```

A successful call returns status 200 and a `UserProfile` object holding the stored details.